Claude Code sessions that run through a Claude apps gateway, Microsoft Foundry, Amazon Bedrock, Claude Platform on AWS, or Google Cloud's Agent Platform do not fetch feature flags from Anthropic. One consequence is that the import flow, which a feature flag enables, stays off in these setups. People on any of those five routes set up their configuration by hand, because `claude import` remains unavailable to them.